**Why is there a model called `claude-fable-5-2-fast`? Is that a different model from Claude Fable 5.2?**

It's the Microsoft Foundry model ID for Claude Fable 5.2 in fast mode. Fast mode runs the same model with a faster inference configuration, with no change to intelligence or capabilities, at premium pricing.

Microsoft Foundry gives fast mode its own model IDs, each ending in `-fast`, and the deployment sets the speed. Send your Messages API requests to a deployment of the fast mode model and leave the `speed` parameter out. That differs from the Claude API, where you keep the ID `claude-fable-5-2` and add `speed: "fast"`.

To fall back to standard speed on Foundry, retry on a deployment of the standard model. Fast mode for Claude Fable 5.2 is offered on Microsoft Foundry (hosted on Anthropic).